**My MCP server needs credentials. I figured I'd put the token in the `mcp_servers` entry when creating my Managed Agent. Which field is it?**

Authentication doesn't go there. In Claude Managed Agents, the agent's `mcp_servers` declaration identifies the server, for example `{ type: "url", name: "my-tools", url: "https://my-mcp-server.example.com/sse" }`. Credentials for MCP server URLs are stored in a vault, and the session attaches the vault by ID. With the TypeScript SDK's beta `client.beta.sessions.create`:

```typescript
const session = await client.beta.sessions.create({
  agent: agent.id,
  environment_id: environment.id,
  async_tools: { type: "enabled" },
  vault_ids: [vault.id],
});
```

`vault` stands for an existing vault that holds the credentials for the server URLs the agent declares. Since `vault_ids` is an array, a session can attach one vault or several.